**Whose role is this ARN in our key policy?**

*I inherited an AWS account and found `AllowAnthropicCMEKCrypto` on a KMS key, pointing at account 915198916910. What's that principal, and what can it do through this statement?*

That statement belongs to Anthropic's customer-managed encryption key (CMEK) setup for Claude. Its principal is the role `arn:aws:iam::915198916910:role/anthropic-cmek-client-us`. The statement allows two actions, `kms:Encrypt` and `kms:Decrypt`, and sets `Resource` to `"*"`:

```json
"Effect": "Allow",
"Principal": {
  "AWS": "arn:aws:iam::915198916910:role/anthropic-cmek-client-us"
},
"Action": ["kms:Encrypt", "kms:Decrypt"],
"Resource": "*"
```

In the version that limits the key to specific workspaces, the statement also has a `Condition` block that matches your Anthropic organization ID and the compartment IDs of the workspaces allowed to use the key.